An engineer reads out a fingerprint, and the Owner can't locate it under **Certificates** on the tunnel's page, although this install has connected to the Claude Enterprise MCP tunnel before. Its proxy may be running on an older certificate authority (CA) that the fingerprint command leaves out. A blank result from such an install points the same way. In both situations, the recorded old fingerprint joins the list, under the check's step "Add any other CA that a proxy might still serve."